"How long do we keep half-finished calls?" asks Amara, who manages storage spending for an expense-approval tool. Some managers answer the tool's follow-up question at once and others take far longer, while the saved state piles up in a shared database.

The Model Context Protocol (MCP) proposal SEP-2322 (Multi Round-Trip Requests, created 2026-02-03) identifies this as a cost of shared persistent storage. The layer needs garbage collection logic to decide when state can be removed. Aggressive cleanup lowers storage cost but limits how long users have to respond, and less aggressive cleanup accommodates slow users but raises storage cost. Horizontally scaled deployments also need distributed locking or consensus protocols.

For tools that accumulate no server-side state, the proposal's mechanism avoids that storage layer. SEP-2322 is Final and preserved as history, so Amara's team should take requirements from the current MCP specification.